A hobbyist building a book-club video app gets names back from a native library as raw character pointers, some wide and some UTF-8, and needs to show them in a C# label.

For this direction, the UI Integration Guide for Zoom Video SDK Windows (part of the Zoom plugin in anthropics/knowledge-work-plugins) constructs a managed `String^` in C++/CLI with `gcnew`. A `wchar_t*` goes straight into the constructor. A UTF-8 `char*` is passed with a start index of 0, its `strlen`, and `System::Text::Encoding::UTF8`:

```cpp
String^ GetName() {
    const wchar_t* name = m_pNative->getName();
    return name ? gcnew String(name) : nullptr;
}

String^ GetNameUtf8() {
    const char* name = m_pNative->getNameUtf8();
    return name ? gcnew String(name, 0, strlen(name), System::Text::Encoding::UTF8) : nullptr;
}
```

Both functions test the native pointer first and return `nullptr` when it is null, so no string is built from a missing value.